**Moving a library helpdesk to a smaller model**

To cut costs, a public library moves its catalogue chat from Claude Sonnet 5.5 to Claude Haiku 5.5. The old setup sent background refreshes while patrons browsed the shelves. Should they stay?

On Haiku 5.5, choose the prompt cache duration by the any-model rules, not the keep-warm rules. It reads the cache at the standard 0.1x the input price, twice the 0.05x of Claude Opus 5.5 and Claude Sonnet 5.5. By list prices, each keep-alive request therefore costs twice as much relative to the input price, even though a `max_tokens: 0` request did refresh Haiku 5.5's cache in testing.

- Turns seconds apart: 5-minute default.
- About 1 gap in 20 or more between 5 minutes and an hour, few longer: 1-hour duration.
- About 60% or more of pauses over 5 minutes also exceed an hour: 5-minute default.